Embedded websites in a custom connector's MCP App are available to a limited set of organizations, and not in every conversation. Even in a conversation where they are available, a site can be left out, either because the origins failed Claude's own check or because they weren't allowed. For a connector added to Claude by URL, this case is identified in the developer console by the line that begins with `[mcp-ext-apps-host]`, names `frameDomains`, and contains:

```text
was opened without the sites its resource declares
```